Older social sign-in records in the Claude Compliance API feed (`GET /v1/compliance/activities`) can lack any statement of how the user authenticated, because activities recorded before that field existed may omit it. The field in question is `auth_method` on `social_login_succeeded`, and when present it holds `"social"`, `"unspecified"` or null. The values `"not_used"`, `"unspecified"` and null belong to a second optional field on the same activity, `mfa_method`.